**Bug ticket: a huge `repeat` value reached the desktop**

*Component:* Python driver for the beta computer toolset in the Anthropic SDK. (The ticket is hypothetical.)

*Report.* In a test, a `key` call with a `repeat` count of 5000 went straight through to the desktop. The reporter expected the SDK to reject it.

*Triage.* The SDK behaved as designed. It sets no limit on `repeat`, `duration`, or `scroll_amount`, and a driver shouldn't depend on it to check a call's input at all. Of the five recommended safety steps, the SDK applies one, gating actions through the `confirm` approval callable. Refusing input the desktop shouldn't honor is among the four left to the driver and the deployment, alongside isolation, keeping terminals and launchers away, and distrusting screen content. The computer use tool's security considerations also apply.

*Rejected fix.* The first patch used `min(repeat, 50)`. That moves the value into range, and the recommended handling is to refuse the call.

*Accepted fix.* The driver calls this helper before pressing any key. The cap of 50 is this team's own number.

```python
from anthropic.tools import ToolError

MAX_REPEAT = 50


def check_repeat(repeat: int) -> None:
    if repeat > MAX_REPEAT:
        raise ToolError(f"repeat {repeat} is above the limit of {MAX_REPEAT}")
```

Claude reads the `ToolError` message and can send a corrected call, which is why the message states the limit. A TypeScript driver throws `ToolError` for the same purpose.

*Follow-up tickets.* Add matching refusals for a `wait` of several minutes, a very large `scroll_amount`, and a point that falls outside the screenshot.